**The `computer_toolset_20260801` entry in `tools`**

`computer_toolset_20260801` provides computer use on Claude Fable 5.2 in place of `computer_20251124`, which returns a 400 error on every platform except Amazon Bedrock. The entry is sent with no `name` and no display dimensions, and the earlier tool's beta header is dropped:

```json
{"type": "computer_toolset_20260801"}
```

Changing the declaration is only part of the migration from Claude Fable 5.1. The agent loop also has to be updated for the toolset.